Claude Md Composer is a plugin listed in the Claude marketplace on claude.com. According to its listing, it audits, composes, and refactors CLAUDE.md files, which the listing also calls memory files. The approach it follows is named the "recipe book, not filing cabinet" pattern. Three goals for those memory files are stated alongside the pattern: they should stay scannable, token-lean, and organized.